**Someone deleted the IAM roles for our EFS bucket. Can I just redeploy the CloudFormation stack?**

*My usual fix would be to update the stack, or tear it down and create a fresh one.*

Avoid both here. When something removes Anthropic's access to a customer-owned Amazon S3 bucket used with Enterprise Frontier Safeguards (EFS, in beta), the IAM roles have to be restored exactly as they were. For a bucket set up with CloudFormation, three actions are off limits: deleting the stack, updating the stack, and creating a second stack for the same bucket. Leave the stack untouched and contact your Anthropic account team at once. Speed matters because Anthropic retries writes of Sealed Safety Data for a limited time only.